Two of the files that Hana's archive-search tool returns never show up in her app's download panel, and a third shows no size. Her MCP (Model Context Protocol) server sends a number as the name for the first two and the text "12 KB" as the size of the third.

Her app reads `SDKMcpResourceLink` entries in the TypeScript Agent SDK (v0.3.257 or later), each built by Claude Code from a `resource_link` block. Claude Code drops any block whose `uri` or `name` isn't a string, which explains the missing files. It leaves out an optional field whose value has the wrong type, which explains the missing size. Hana's server should send string names and give `size` as a number of bytes. The optional `annotations` field carries the block's MCP annotations object.

```typescript
type SDKMcpResourceLink = {
  uri: string;
  name: string;
  title?: string;
  description?: string;
  mimeType?: string;
  size?: number;
  annotations?: Record<string, unknown>;
};
```